**Are Access Transparency checkpoints full snapshots of the log, published on a timer?**

*Trying to estimate how much storage keeping them will take.*

Neither part holds. A checkpoint in the Access Transparency transparency log (beta) is a short text document, not a copy of the entries. It states three things: the log's origin (`axt.anthropic.com/<your organization UUID>`), the log's current size, and the root hash of the Merkle tree, which commits to every leaf, meaning every event appended so far. Each checkpoint also carries a signature from one or more of the log's signing keys, so your parser should allow for several signatures. Publication follows growth rather than a clock: Anthropic publishes a signed checkpoint whenever your log grows.